**`char_begin` and `char_end` in the Hardware Buddy BLE protocol**

`char_begin` and `char_end` are the commands that open and close a folder push, the transfer of a dropped folder from the Claude desktop app to a Hardware Buddy device over Bluetooth LE. `char_begin` carries a `name` and a `total`, and the device acknowledges each command with a matching ack. Between the two, the file/chunk/file_end sequence repeats once for every file.

```
desktop:  {"cmd":"char_begin","name":"bufo","total":184320}
device:   {"ack":"char_begin","ok":true}

          ...repeat file/chunk/file_end for each file...

desktop:  {"cmd":"char_end"}
device:   {"ack":"char_end","ok":true}
```